# A Conversation About Tracing a Managed Agent With a Self-Hosted Sandbox

Priya had just joined a team running Claude Managed Agents with tools in a self-hosted sandbox. She asked Tomás why her OpenTelemetry view looked incomplete.

**Priya:** First, the vocabulary. What separates a span from a trace?

**Tomás:** A trace records one request in full as it travels through our system. Each step inside it, a model request or a tool use for example, is a span.

**Priya:** I turned on SDK tracing in our code, and nobody had to approve it.

**Tomás:** Right, tracing from the Anthropic SDK requires no permission. What do you see?

**Priya:** Sessions API requests, the tools in our sandbox, and the file uploads we make through the SDK. No agent turns.

**Tomás:** That matches the design. SDK tracing captures client-side work: self-hosted sandbox tools, client tools that the tool runner executes, and other SDK requests like those uploads. Managed Agents turns come only from API tracing, where the Claude API produces the spans.

**Priya:** Should I swap SDK tracing for API tracing, then?

**Tomás:** You would gain the turns and keep the Sessions API requests, since both kinds trace those. The sandbox tools and uploads would disappear, though. Turns and sandbox tools together take both kinds.

**Priya:** Can I add API tracing myself?

**Tomás:** Only with the Admin permission. API tracing needs it when used alone and when paired with SDK tracing. It also needs a supported platform: the Claude API, Claude Platform on AWS, or Claude Models on Google Cloud (Anthropic managed). We call the Claude API directly, so ask an Admin.